A SPIFFE ID such as `spiffe://prod.example.com/k8s-nodegroup/ns/my-namespace/sa/my-service-account` names a trust domain, a node group, a namespace and a Kubernetes service account. It follows the pattern `spiffe://<trust-domain>/<node-group>/ns/<namespace>/sa/<service-account>`. On Unix hosts, the pattern is `spiffe://<trust-domain>/<node-group>/workload/<identifier>`. Both patterns are the default node group templates of Idira Secure Workload Access (SWA), and filling in the right one yields the ID to match in a Claude API federation rule.